A quality coach wants each finished customer call and its transcript loaded into a review tool, yet the developer's script keeps finding recording rows with no downloadable media, and some transcript downloads fail or return a payload that looks different than expected. These cases appear in the Zoom Contact Center reference of the Zoom plugin, a partner-built Claude plugin, which gives four pieces of advice. Check recording duration and status before attempting a download. Handle the not-ready and no-recording states explicitly. For newly completed engagements, retry with bounded backoff, meaning waits between attempts with a limit on retrying. Keep fallback handling for recording metadata that is empty or partial. The developer rewrites the script to inspect status first, branch on those two states, and retry recent calls within a set limit.